**Checking for the bundled CLI before a merge**

Before certain changes to the Claude Agent SDK for Python are merged, each wheel is checked to confirm that the bundled Claude Code CLI is inside it. The check comes with a dry run of the full build matrix. It applies to a pull request that modifies `pyproject.toml`, the publish workflow, or the build scripts. The workflow in the claude-agent-sdk-python repository that does this is `build-wheel-check.yml`.